Curious how the Claude API reacts to a differently shaped value, the author of a crossword-clue generator wants to send a single string where a list of stop sequences is expected. Her Java code has only ever passed the documented type.

The Anthropic Java SDK lets a documented JSON body parameter or property take a value that is undocumented or that the SDK doesn't support. She passes a `JsonValue`, the SDK's JSON value class, to the usual builder method:

```java
MessageCreateParams params = MessageCreateParams.builder()
    .maxTokens(1024L)
    .addUserMessage("Write a clue for ORCHARD")
    .model(Model.CLAUDE_OPUS_5_6)
    // For illustration: a string instead of the documented list
    .stopSequences(JsonValue.from("STOP"))
    .build();
```

Three fields of a Messages request don't allow this: `model`, `maxTokens`, and `thinking` when its value is non-null. Because the SDK inspects them before sending, both `create()` and `createStreaming()` throw `AnthropicInvalidDataException`. A model without a constant is created with `Model.of()` instead.